**Fixed instructions ahead of a changing chat**

Ahmed maintains a support bot for a bicycle shop. Its instructions to Claude are long and identical on every request, while the customer's chat underneath grows with each message. He wonders whether he must choose between caching the instructions and caching the chat.

With prompt caching on the Messages API he can have both. A system prompt that never changes can be given a `cache_control` marker of its own; a marker shows where the text to cache ends. Automatic caching then handles the conversation that follows the system prompt.

To turn automatic caching on, Ahmed passes `cache_control={"type": "ephemeral"}` to `messages.create()` in the Python SDK, next to `model` and `messages`, and includes it in every request. The API moves that automatic marker to the end of each request, while his own marker stays on the system prompt.